# Worked Example: Account-Level Outbound Calling in Zoom Phone

A developer wants to review an account's outbound calling countries and regions, change them, and then adjust the account's exception rules. She looks up the paths in `skills/rest-api/references/phone.md`, the Zoom Phone API inventory in the Zoom plugin (`partner-built/zoom-plugin`) of Anthropic's knowledge-work-plugins GitHub repository. The file gives the base URL as `https://api.zoom.us/v2` and lists 24 operations under Outbound Calling, next to smaller tags such as Monitoring Groups (9), Line Keys (3) and IVR (2).

At the account level the path prefix contains no ID, unlike the site, user and common area prefixes. She starts with countries and regions, where every level offers a GET to read and a PATCH to update.

```
GET   https://api.zoom.us/v2/phone/outbound_calling/countries_regions
PATCH https://api.zoom.us/v2/phone/outbound_calling/countries_regions
```

These calls are `GetAccountOutboundCallingCountriesAndRegions` and `UpdateAccountOutboundCallingCountriesOrRegions`.

Next she lists the existing exception rules and adds a new one.

```
GET  https://api.zoom.us/v2/phone/outbound_calling/exception_rules
POST https://api.zoom.us/v2/phone/outbound_calling/exception_rules
```

The operation IDs here are `listAccountOutboundCallingExceptionRule` and `AddAccountOutboundCallingExceptionRule`.

To edit one rule or remove it, she appends the rule's ID.

```
PATCH  https://api.zoom.us/v2/phone/outbound_calling/exception_rules/{exceptionRuleId}
DELETE https://api.zoom.us/v2/phone/outbound_calling/exception_rules/{exceptionRuleId}
```

The PATCH is `UpdateAccountOutboundCallingExceptionRule`, and the DELETE is `deleteAccountOutboundCallingExceptionRule`. When she wants to check the edited rule, she finds that the inventory has no GET on the `{exceptionRuleId}` path at any level, so she calls the list operation again. Had the work concerned a site, a user or a common area, the same six requests would apply under that level's prefix.